# Design note: what the choice of credential variable changes in Claude Code

A developer who connects Claude Code to an LLM gateway, the organization's proxy in front of the model provider, decides where to put the gateway credential. That decision has two separate effects.

**The header on the wire.** The credential's source determines the HTTP header. A value in `ANTHROPIC_AUTH_TOKEN` travels as `Authorization: Bearer`. A value in `ANTHROPIC_API_KEY` travels as `x-api-key`. A credential supplied by `apiKeyHelper`, the option for credentials that rotate or come from a vault, is sent in both headers. Picking the wrong variable puts the credential in a header that the gateway does not read, and the request ends in `401`.

**The handover from a claude.ai login.** For a user who is also signed in to claude.ai and sets gateway variables for the CLI or the VS Code extension, the two variables take over differently. `ANTHROPIC_AUTH_TOKEN` supersedes the login at once and needs no further step. `ANTHROPIC_API_KEY` waits for approval: before sending a message, the user sets the key and the base URL in the shell, runs `claude`, and approves the key at the prompt. In the meantime, both interactive sessions and the extension stay on the claude.ai login.

**Where the values are read.** The Claude Code CLI takes gateway variables from the shell or from a settings file. It is one surface among several. The rest are the VS Code extension, the desktop app, GitHub Actions, the Agent SDK, and the cloud surfaces, which include Claude Tag and the web.